**Decision record: shipping workflows while the SDK upgrade is on hold**

*Situation.* Our TypeScript service creates agents on Claude Managed Agents (beta). We need dynamic workflows, the feature that lets an agent write a workflow and run it across many agents, for a nightly catalog check. The installed SDK release has no types for the `multiagent_20261001` block or the `workflow_run.*` events. We asked the platform team to upgrade, which is the preferred fix, and they declined for this quarter.

*Options rejected.* Casting the block to force it through the old client, casting the events, and suppressing the type checker. None of these is an accepted way to make an older SDK take the feature.

*Decision.* With the upgrade declined, the fallback is to build the request with cURL or the `ant` CLI. The same fallback would apply if no release had the types yet. We chose `ant` and defined the agent in an `ant apply` agent file. The block that `agents.create()` would receive as `multiagent` sits in the file's YAML frontmatter (other agent settings omitted):

```yaml
---
multiagent:
  type: multiagent_20261001
  workflows:
    type: enabled
---
```

*Run duration.* The check should take about an hour, and we don't want a run to stay alive for the default 24 hours. The agent can set a shorter lifetime, and we request it in the system prompt: "Give the run a three-hour time limit." That value is a few times the expected duration and well under 24 hours.

*Follow-up.* A note in the service's repository asks the owners to upgrade the SDK.